Tomasz sells commercial flooring and was in client meetings all of the previous day. He doesn't want to scroll through a call history or learn search filters; he just wants to ask what he missed.

With the RingCentral Phone plugin in Claude, he can ask in ordinary language. The plugin's Claude marketplace listing gives three example questions: "Who called me yesterday?", "Find my texts with Alex," and "Do I have any unread voicemails?" According to the listing, RingCentral Phone can then retrieve the relevant information from the user's RingCentral account. For Tomasz, typing the first question brings back the callers from his own account, and the third tells him whether any voicemail is still waiting to be heard.